**How many work items are waiting to be picked up**

The count of work items still waiting to be picked up in an environment's work queue is available from the Claude API. Calling the beta endpoint `GET /v1/environments/{environment_id}/work/stats`, named Get Queue Statistics, yields a `BetaSelfHostedWorkQueueStats` object. If three items were waiting, the object would report the number 3 in the field that tracks this backlog, which is `depth`.